**The sarek samplesheet format in nextflow-development**

For nf-core sarek, the variant-calling pipeline, the `nextflow-development` skill in Anthropic's Bio-Research plugin specifies a samplesheet CSV with six columns: `patient`, `sample`, `lane`, `fastq_1`, `fastq_2` and `status`. Its example lists two samples under the same patient, `patient1`. The tumor sample carries status 1 and the normal sample carries status 0.

```csv
patient,sample,lane,fastq_1,fastq_2,status
patient1,tumor,L001,/abs/path/tumor_R1.fq.gz,/abs/path/tumor_R2.fq.gz,1
patient1,normal,L001,/abs/path/normal_R1.fq.gz,/abs/path/normal_R2.fq.gz,0
```